`cypress-docs` is the documentation skill in the Cypress plugin for Claude, listed in the claude.com marketplace. It searches and extracts Cypress information from the official documentation at docs.cypress.io and cypress.io. The skill gives Claude two instructions: prefer the LLM markdown found under `/llm/*`, and refuse claims about Cypress API or behavior that are unverified.